Counting how many recipients a member-owned plugin has is a short loop in Python, because iteration pulls in additional pages automatically. The code needs an Enterprise Admin API key with `read:plugins` for a Claude Enterprise organization.

```python
client = anthropic.Anthropic()

shares = client.organization.plugins.shares.list("plugin_01Mr2wP7sU3aJ8vX5cY6nS9t")

count = 0
for share in shares:
    count += 1
print(count)
```

The plugin ID is passed positionally to the Python SDK's Plugins API method `client.organization.plugins.shares.list`.